`"caching": {"type": "ephemeral", "ttl": "5m"}` is the entry that caches the advisor model's own prompt in the Claude API advisor tool (beta). Its value has the same shape as a cache breakpoint, and it sits in the tool definition:

```json
{
  "type": "advisor_20260301",
  "name": "advisor",
  "model": "claude-opus-5-5",
  "caching": {"type": "ephemeral", "ttl": "5m"}
}
```

A definition that omits `caching` leaves the advisor prompt uncached.